At a harbor office, the tide-prediction app's developer runs parallel Claude workers over a flaky marina link. When one connection silently drops, the final report never appears, and the developer's fix has been to kill the process by hand.

Claude Platform's orchestration mode example puts a time limit on each API call that a subagent (a nested agent loop handling one subtask) makes. In the Python SDK it is an argument on the request:

```python
REQUEST_TIMEOUT_SECONDS = 600

with client.messages.stream(
    model=model,
    max_tokens=64000,
    messages=messages,
    timeout=REQUEST_TIMEOUT_SECONDS,
) as stream:
    response = stream.get_final_message()
```

With that bound, a dropped connection degrades the one affected subagent while the overall run avoids stalling. The limit applies per request, not to a subagent's whole lifetime. Shell commands have a separate setting, `BASH_TIMEOUT_SECONDS = 60`.